**Q: A reviewer flagged my Claude Managed Agents script. It creates a session, sends the task, and then starts listening for events. That mirrors how I call any other API, so what is wrong with it?**

The last two steps are reversed. In Claude Managed Agents, runtime code should have the event stream open before it sends the kickoff, which is the event that starts the agent's work. The sequence to use is:

1. Create the session with `sessions.create()`.
2. Open the session's event stream.
3. Send the kickoff event.

The same order applies to both kinds of kickoff: `user.define_outcome` with a rubric, the default when the job is one deliverable, or `user.message` for conversational sessions. Pick one of those two, never both.